After default cleanup, a lab manager reviewing a technician's single-cell results notices that one cluster seems defined by poor cell quality instead of biology. The plots still show many weak cells, and she asks whether the filter should be tighter.

The single-cell-rna-qc skill in Anthropic's bio-research plugin filters with the median absolute deviation (MAD), marking cells outside these bounds as outliers:

```
Outlier bounds = median ± n_MADs × MAD
```

A lower number of MADs narrows the bounds and makes filtering more stringent. The skill's scverse QC guidelines suggest considering that in three cases: high ambient RNA contamination is suspected, many low-quality cells appear in the visualizations, or downstream analysis shows quality-driven clustering. Her data matches two of these. The technician reruns QC below the deliberately permissive defaults of 5 MADs for log-transformed counts and genes and 3 MADs for mitochondrial percentage.